In Anthropic's Claude for Manufacturing plugin, the `ncr-writeup` skill has a specific scoping rule for a drifting process. The suspect scope, meaning the set of parts the cause could have reached, is expressed as a time window. Each end of that window is bounded by whatever evidence is actually available, and convenience is not an acceptable basis for either boundary.